Connector use recorded while members had Chat and Cowork unified turned on is tracked in two parts by the Claude platform's organization Analytics API. Use in Cowork sessions is described by `AnalyticsConnectorChatCoworkUnifiedSessionsMetrics`, and use in chat conversations by `AnalyticsConnectorChatCoworkUnifiedChatMetrics`. A connector's full day in Chat and Cowork unified, with chat conversation use under `chat` and Cowork session use under `sessions`, is the object `AnalyticsConnectorChatCoworkUnifiedMetrics`.